`http://hello-mcp:9000` is the route target in the proxy config of the MCP tunnels quickstart for Claude Platform (research preview). Its host, `hello-mcp`, is the Docker Compose service name of the sample MCP server. Its port is the one set in the Python script `hello_server.py`:

```python
mcp.run(transport="streamable-http", host="0.0.0.0", port=9000, stateless_http=True)
```

The key paired with this target under `routes` is `echo`, the subdomain that Claude calls in `https://echo.<your-tunnel-domain>/mcp`.